To find out which endpoints Zoom offers for Workforce Management, the official description is Zoom API Hub's OpenAPI document at `https://developers.zoom.us/api-hub/workforce-management/methods/endpoints.json`. The `paths` object of that document was used to generate an inventory of methods and paths for the Zoom plugin for Claude. That inventory is the file `partner-built/zoom-plugin/skills/rest-api/references/workforce-management.md` in the GitHub repository `anthropics/knowledge-work-plugins`, where it belongs to the plugin's `rest-api` skill and mirrors the OpenAPI document for this product area.